Letting Claude build, deploy and manage sites within a team's existing workflows is the purpose given for the integrations in the Claude Marketplace listing for Netlify Enterprise. GitHub and GitLab are named individually, along with the Netlify MCP server, where MCP stands for Model Context Protocol. Major content management system (CMS), commerce and data platforms are also covered, under the heading "Connect to the tools you already use".